Support lead Hannah has an agent that drafts replies to customers. To give it context, she copies ticket details out of another system and pastes them into each prompt. Her company already runs a tool server for that system, and she'd like the agent to call it directly.

The Claude Agent SDK connects an agent to external tools with MCP, and the option that configures those external tool servers is `mcpServers` in TypeScript or `mcp_servers` in Python. Hannah's developer adds the server under that option in the object passed to `query()`, which is `Options` in TypeScript or `ClaudeAgentOptions` in Python.

Approval is configured through other options. `allowedTools` / `allowed_tools` controls which tool calls are pre-approved, and `permissionMode` / `permission_mode` controls what the agent can do without approval.